**Once we turn on centralized management in Claude Enterprise, a parent-level admin doesn't automatically get inside each organization, correct?**

Correct. A role at the parent organization, which represents your company across its Claude organizations, doesn't grant access inside an organization by default. Every organization retains its own members, roles, and settings, along with organization-level security controls such as IP allowlisting, tenant restrictions, and session duration. One thing does reach across the boundary: Compliance API keys created at the parent can read data across organizations. Anthropic described this arrangement when it announced centralized management on November 5, 2026.